A data engineer is loading Claude plan changes, device registrations and tunnel events into one warehouse table. He began with a separate parser for each kind of event and keeps rewriting the same columns.

The subscription, trusted-device and MCP tunnel activities returned by `GET /v1/compliance/activities` in Anthropic's Compliance API share a common set of fields, so one base schema fits them all. Each includes an `actor`, which is one of 12 actor types such as `APIActor`, `UserActor` or `UnauthenticatedUserActor`. The fields `type`, `id` and `created_at` are optional strings. The fields `organization_id` and `organization_uuid` are optional and also nullable.

He makes `actor` the only required shared column and lets the other five be empty. The value of `type`, such as `subscription_upgraded` or `tunnel_archived`, then tells the loader which additional fields to read.